`rbac_group_grants_owner_access` and `rbac_group_owner_access_unconfirmed` are error codes that the Claude API's Remove RBAC Group Member endpoint can return, and each comes with HTTP status 400. They appear in the response body as the value of `error.details.error_code`. The endpoint, which removes a User from an RBAC Group for Claude Enterprise organizations only, has one further specific code with status 403, and it can return the general HTTP errors as well.